An underwriter opens each new submission by hunting for the basics and piecing together the risk by hand, and he wonders how much of that a system could do before the file reaches him. In DXC Technology's Assure platform, this job belongs to the document intelligence layer, as Anthropic's case study describes it. When a document lands, Claude classifies its type in under a second. It extracts the details that matter, namely the policy, the party, the amount and the date, and it flags what a human needs to do. The same layer serves underwriting: it reads the submission, structures the risk, and frames it for the underwriter on an exception basis. Document intelligence is one of four layers in Assure, DXC's orchestration platform for insurance.